**My FHIR batch request came back 200 OK, so I assume every operation in it worked?**

Not necessarily. A FHIR batch Bundle can return HTTP 200 OK overall while its `"batch-response"` holds mixed results, one per entry. The `fhir-developer` skill in Anthropic's Claude for Healthcare plugin shows a batch whose three entries return 200 OK, 404 Not Found and 201 Created. The failed entry, a GET of `Patient/999`, reports its error as an OperationOutcome resource inside `response.outcome`, with severity `"error"` and code `"not-found"`:

```json
{
  "response": {
    "status": "404 Not Found",
    "outcome": {
      "resourceType": "OperationOutcome",
      "issue": [{"severity": "error", "code": "not-found"}]
    }
  }
}
```

Each entry's `"status"` is what tells you whether that operation succeeded.